Now and then, a tax-preparation startup's Claude agent quits halfway through a long background test run because the API was briefly overloaded. The tests were nearly done, and the whole session has to begin again. The developer creates the Python client with no arguments.

That client retries a failed request 2 times, the SDK's default. In an async tool loop, where the program calls the Claude Messages API while a slow tool call is still running in the background, a short overload that outlasts those retries ends the loop. The fix is a higher retry count, set when the client is created. Anthropic's Python example allows up to 10 retries:

```python
import anthropic

client = anthropic.Anthropic(max_retries=10)
```

The loop can still stop after an error, so the program also needs code that ends its running calls in that case.